**Q: I've always assumed response headers are lost when an SDK call errors out. Writing a logger for our Claude API PHP code, so can I record headers for successes only?**

You can record them for error responses as well. The Claude API PHP SDK exposes response headers in two places, depending on the outcome.

For a successful call, go through the `->raw` accessor, for example `$client->messages->raw->create([...])`. It returns the HTTP response, and you read a header like this:

```php
$response->getHeaderLine('anthropic-ratelimit-requests-remaining');
```

For a call that fails with an error, the headers are on the exception. Inside your `catch` block, read them from `$e->response`. Your logger therefore needs two paths: one fed by the raw response after a success, and one fed by `$e->response` after an error.